Two different dates show up in example calls that delete a Managed Agents session resource with `DELETE /v1/sessions/{session_id}/resources/{resource_id}`. The date `2026-10-21` is the API version, sent as the value of the `anthropic-version` header. The date `2026-04-01` is part of the beta name `managed-agents-2026-04-01`, sent as the value of the `anthropic-beta` header. The Claude API's examples for this beta endpoint, Delete Session Resource, send both headers together.